**Which identity vendors can issue MCP ID-JAGs, which only accept them, and does a blank in the MCP support table mean "no"?**

A blank doesn't mean no. The implementation table for MCP Enterprise-Managed Authorization isn't comprehensive and records documented support only, so an empty cell or a missing product doesn't show that a role is unsupported.

There are two roles. The enterprise identity provider issues the ID-JAG (Identity Assertion JWT Authorization Grant), and the MCP server's authorization server accepts it. Athenz, Descope, Janssen Project, Okta, Ping Identity and ThunderID have documented support for both. Auth0, AuthPlane, Keycloak, Scalekit, Stytch and WorkOS AuthKit are documented only for accepting. Among those six, Auth0, Scalekit and WorkOS AuthKit are in early access, Keycloak is Experimental, and AuthPlane and Stytch are Available.